**`/mnt/memory` in a per-session image**

`/mnt/memory` is the directory under which the SDK's `EnvironmentWorker` places local copies of a session's memory stores in a Claude Managed Agents (beta) self-hosted sandbox. An image built to run one session per container must make this path writable. Bind-mounting the memory directories to the host is unnecessary, for two reasons: the worker uploads changes before the sandbox exits, and throwing the sandbox away leaves nothing behind that needs cleaning.